Two Office Depot rows dated March 12, one for USD 47.50 and one for USD 62.50, can look like a double entry in a QuickBooks export. They carry the same transaction id (`TxnID`) because they are parts of one USD 110 purchase divided between "Office Supplies" and "Equipment." Flagging them would have the owner chasing a problem that does not exist, since splits of one transaction are never duplicates. This example of a split across general ledger categories comes from the gotchas reference of month-end-prep, a skill in Anthropic's small-business plugin.